**Q: Is there a Swift way to check if Zoom AI Companion is enabled in an embedded meeting? I've only seen Android snippets.**

A: There is. The partner-built Zoom plugin for Claude (anthropics/knowledge-work-plugins) includes an iOS example in its AI Companion Integration guide. With Zoom's Meeting SDK for iOS, you start from `MobileRTC.shared()`, get the meeting service, and ask it for the AI Companion controller with `getInMeetingAICompanionController()`. Calling `isAICompanionEnabled()` on that controller reports whether AI Companion, Zoom's set of AI meeting features, is on. The example uses optional chaining and unwraps the result with `if let`:

```swift
let aiController = MobileRTC.shared().getMeetingService()?.getInMeetingAICompanionController()

if let isEnabled = aiController?.isAICompanionEnabled() {
    print("AI Companion enabled: \(isEnabled)")
}
```